`sudo install -d -m 0700 -o 65532 -g 65532 data` takes the place of the usual commands for preparing the deployment directory when you reuse Docker Compose files for a replacement Claude Enterprise MCP tunnel. Run it in your directory:

```bash
sudo install -d -m 0700 -o 65532 -g 65532 data
```

Also set `TUNNEL_ID` and `TUNNEL_DOMAIN` in `.env` to the new tunnel's ID and domain, once the Owner has created it and before installing. Reuse doesn't apply if the compromised tunnel's banner said "This is a beta tunnel."